**The `fastMode` setting on Google Cloud providers**

`"fastMode": true` is the Claude Code setting for fast mode, the faster configuration with higher per-token pricing. Saved in user, project, local or managed settings, it has no effect on Google Cloud's Agent Platform or on Claude Models on Google Cloud (Anthropic managed). On those two providers, run `/fast` in each interactive session, or pass the value through `--settings` in non-interactive mode. This example works on the Anthropic-managed provider:

```bash
claude -p "Summarize this project" --model claude-opus-5-5 --settings '{"fastMode": true}'
```